# Worked example: starting a session that begins work immediately

A team wants a Managed Agents session in the Claude API (beta) to update a changelog in a GitHub repository without a separate follow-up message. One call to `POST /v1/sessions` can set this up.

**Step 1: the required pair.** The body needs `agent` and `environment_id`. The environment ID (1 to 128 characters) selects the container configuration the session uses.

**Step 2: credentials.** The agent needs a stored credential, so the team lists the vault that holds it in `vault_ids`. So far the body is:

```json
{
  "agent": "AGENT_ID",
  "environment_id": "ENVIRONMENT_ID",
  "title": "Changelog update",
  "vault_ids": ["VAULT_ID"]
}
```

**Step 3: the repository.** The team adds the repository to the `resources` array, which mounts it into the session's container. The same array could also mount files or a memory store.

**Step 4: the first instructions.** `initial_events` accepts up to 50 events and handles them in the order given. Only `user.message` and `user.define_outcome` are supported. The team places a `user.message` with background first, then a `user.define_outcome` describing the finished changelog. The agent begins work when it receives the outcome event.

**Step 5: responsiveness during tool calls.** The team considers `async_tools`, which would let the agent continue working and answer messages while tool calls are running. It is disabled by default and available only on select models. Because `enabled` makes creation fail on an unsupported model, and nobody plans to message this session mid-run, the team omits it.